**Handover memo to the incoming server administrator**

You are taking over our self-hosted Claude Managed Agents server, which has risk detection turned on. This feature has Claude review what our agents did in their sessions and report risky behavior. Here is what you inherit.

*Schedule.* A check runs daily and covers sessions that are new or have changed. If you need results before the next one, open the console on the server and click **Run check**.

*Coverage.* The server lets you choose which agents are reviewed. We followed the recommended practice and turned risk detection on for all agents, so any agent that someone creates later is reviewed automatically. If you set up another server, check availability first, because some servers can't run risk detection.

*Alerts.* Email requires connecting a mail server to the Managed Agents server, a one-time step that is already done. We get a message when a daily check finds new high-risk sessions (those where an agent did something risky, found a way to, or attempted it) and when a check pauses an agent.

*Paused agents.* Automatic pause is on, so the server pauses an agent when a check finds three or more high-risk sessions in 24 hours. Such an agent waits for an administrator, which now means you, to resume it. You can also pause a flagged agent yourself. A pause stops the agent's running sessions.

*Cleanup.* Deleting a session leaves its review in place. Reviews live in our database and stay there after the session is gone.